**Q: Once we connect Slack, does Claude get some kind of admin view into everything, private channels included?**

It doesn't. Claude Tag, the Claude app that works in Slack, reads with the same visibility a member of your workspace has. It reads and posts in the channels it has been added to. A private channel becomes readable only after someone in that channel invites Claude, and Claude never searches private channels.

Public channels are more open. By default, Claude can search every public channel in the connected workspace by keyword, including ones it hasn't been added to. No admin setting turns that search off, although an Owner of your Claude organization can limit it to channels Claude is in.